The Claude Enterprise seat charge is collected upfront, at the start of the annual billing cycle, for the number of seats on the plan. Seats added during the term are charged immediately at a prorated amount for the remainder of the year. For example, a plan that starts January 1 with 50 seats pays for those 50 upfront, and 10 seats added on April 1 are charged right away for the remaining months. On self-serve Enterprise plans, seats cannot be removed mid-term.